When an integration manages the customized outbound caller ID phone numbers of a Zoom Phone site, three endpoints are involved: add, remove and list. The partner-built Zoom plugin in Anthropic's knowledge-work-plugins repository gives their granular OAuth scopes in its Sites table, with an `:admin` and a `:master` version of each. The `:admin` versions, in the order add, remove, list, are below; only the listing scope has `list_` in front of `site_customized_number`.

```
phone:write:site_customized_number:admin
phone:delete:site_customized_number:admin
phone:read:list_site_customized_number:admin
```